The system prompt can carry format instructions when prefilling is unavailable. Prefilling, in which the developer writes the opening of the `Assistant` turn, is not supported on Claude 4.6 and later models or Claude Mythos Preview. Anthropic gives two substitutes for those models. Instructions in the system prompt are one. Structured outputs is the other, and it applies only when the chosen model supports that feature.